**I was poking around Anthropic's oncall-kit repo and found `test-fixtures/corpus/threads/INC-2015.md`. That's a sample incident someone made up, not a real outage, right?**

Right. In anthropics/oncall-kit, the On-Call Kit, that file is a test fixture whose heading says so: "INC-2015 — 2026-05-23 (FICTIONAL — test fixture)". It imitates an incident thread. An alerts-bot post reports `mq-depth` firing, and a responder named Priya Shah checks the `mq.depth` panel and coordinator logs, then looks for a deploy that touched the coordinator. She gives the root cause as "upstream CI slowdown backpressure", records the fix as "waited; tuned batch size", and resolves the thread at +33m. The person, the date and these details are invented and describe no real incident.